**Q: My MCP server already checks the callback URL's IP when `events/subscribe` comes in. Isn't checking once enough?**

Once is insufficient. Under the MCP Events extension (SEP-3415, 2026-10-05), webhook callback URL validation MUST be performed at delivery time, and not only at subscribe time. The threat is DNS rebinding: an attacker's hostname returns a public IP when you check it at subscribe, then a private IP when you deliver.

At delivery time, the server does three things:

1. It resolves the hostname.
2. It checks the resolved IP against the blocklist of addresses that are not globally routable.
3. It connects directly to that validated IP, sending the original hostname in the `Host` header and in TLS SNI.

Connecting to the validated IP means that the address cannot change between the check and the connection.